**Q: Is there anything in the Claude marketplace that can help me choose a law firm for a particular matter?**

Yes. TopCounsel by The L Suite is a plugin listed in the Claude marketplace for that purpose. Its tagline is "Outside Counsel recommendations from Inhouse Counsel," meaning that lawyers who work inside companies are the source of recommendations about the external lawyers that companies hire. The plugin helps a user find the right outside counsel for a specific matter, and it draws on insights and rankings from The L Suite, a community of in-house counsel. The marketplace listing for TopCounsel has an "Add to Claude" button.